**My MCP tunnel's server certificate is close to expiring. Does replacing it involve calling the Claude API?**

No API call is involved. The setup component for MCP tunnels on Claude Platform (research preview) has a `setup renew-cert` command that issues a new server certificate and signs it with the certificate authority (CA) already stored from setup.

The command takes three flags:

- `--output` sets the destination, as `dir:/path` or `k8s-secret:NAME`.
- `--cert-duration` sets the new certificate's validity period, `2160h` (90 days) by default.
- `--renew-before` skips renewal when the current certificate has more than the given duration left.

With Docker Compose, run:

```bash
docker compose run --rm setup renew-cert --output=dir:/path
```